**Removing a file from every version of a synced plugin**

A file that must disappear from all versions of a repository-synced plugin in a Claude Team or Enterprise organization takes two syncs, when the marketplace holds other plugins as well. The first sync drops the plugin, and the Owner confirms its absence on the **Plugins** page or **Inventory** tab. The second brings in the fixed plugin, whose availability and group settings then need checking. Any password or key in the file is changed beforehand. What differs between the two syncs is the plugin's entry, first taken out and then put back, in `marketplace.json`.